**Is there a Claude plugin that lets me ask questions about my Vazen data in plain conversation?**

There is one called Ask Vazen, listed in the Claude marketplace at claude.com/marketplace/plugins/ask-vazen. Its listing describes it as "Conversational analytics on your Vazen retail data: shelf, sales and shopper data." Those three kinds of data, shelf, sales and shopper, define the scope the listing gives for the plugin, and the data in question is the user's own Vazen retail data. The listing page carries an "Add to Claude" button, which opens in a new tab.